Bug fixes in a bookkeeping app's sync engine need two kinds of follow-up: someone has to hunt for race conditions, and someone has to write tests. The team's agent hands both jobs to clones of itself, each carrying the same broad prompt and the same full set of tools.

Claude Managed Agents (beta) multiagent sessions, where a coordinator agent delegates to other agents in one session, grow in three steps: copies of itself, a cheaper reading worker, and then dedicated specialists. The third step fits when sub-tasks call for different skills. Each skill gets its own agent with its own model, a narrow `system` prompt and only the tools the job needs. List the agents by ID next to `{"type": "self"}`, as in this Python SDK argument for the lead:

```python
multiagent={"type": "multiagent_20261001",
            "subagents": {"type": "enabled",
                          "predefined_agents": [reviewer.id, test_writer.id, {"type": "self"}]}}
```

Here `reviewer` and `test_writer` come from earlier `client.beta.agents.create(...)` calls.